**The Test users list on a Sign in with Claude app**

The **Test users** list holds the email addresses of testers for an OAuth app in the Sign in with Claude beta. It matters when **Who can link**, on the app's **Settings** tab in the Claude Console, reads **Test users only**. If a tester can't sign in under that setting, add the tester's email address to the list.